**We already integrated Linked billing. Can I assume the same OAuth rules carry over unchanged to signing in with Claude?**

Much of it carries over, but not everything. Signing in with Claude, which is in beta, has several things in common with Linked billing: the endpoints, client authentication, token requests, lifetimes and redirect URI rules. Those shared pieces are described in the "OAuth endpoints and parameters" reference. Sign-in also has values and rules of its own, and whenever one of them conflicts with the shared OAuth description, the sign-in rule wins for sign-in requests. Refresh behavior is one example: sign-in has its own refresh rules, which replace those that cover billing connections only.